Writing a policy in natural language and having its alerts routed to existing security tools is the role of Rubrik SAGE. It belongs to the Claude Compliance API integration from Rubrik Agent Cloud, which also shows teams who uses Claude, lets them review activity as the need arises, and flags risky behavior. For a Claude Enterprise organization, the Primary Owner must enable the Compliance API before any such platform is connected.